`POST /v1/organizations/telemetry_destinations` is the Claude API endpoint that registers an OpenTelemetry destination for an organization. A destination is an OTLP/HTTP endpoint, such as a trace collector, that receives spans exported from the organization's workspaces. On the Claude API the full address is `https://api.anthropic.com/v1/organizations/telemetry_destinations`, and the destination's settings travel in a JSON request body. A new destination begins in state `enabled`. One organization can hold at most 10 destinations, and disabled ones count toward that limit.

```
POST https://api.anthropic.com/v1/organizations/telemetry_destinations
Content-Type: application/json
```